To see how an organization's Claude settings line up against the configuration that Anthropic recommends, a Claude Enterprise admin uses the security center, which performs that comparison. As of December 16, 2026, according to Anthropic's Claude changelog, the same tool also displays the Claude for Microsoft 365 controls for Excel, Word, PowerPoint, and Outlook next to the organization's other Claude settings.